**A comparison needs two things on the page**

"One of the smaller coins in the jar" describes a coin relative to others. If the figure shows just one coin, those others are not drawn, and the wording reports something invisible to every reader. A description may compare two things only when both appear in the picture, and more generally it states nothing beyond what the picture carries. Anthropic's `k12-check-for-understanding` skill, in the GitHub repository anthropics/k12-teacher-skills, sets this requirement for the figures in its math checks.